`message_start`, the first event of a basic Claude Messages API text stream, carries a message whose `content` is empty and whose `stop_reason` is `null`. It includes initial `usage` with `input_tokens` and `output_tokens`, for example `{"input_tokens": 25, "output_tokens": 1}`. The real stop reason comes later, in a `message_delta` event:

```sse
event: message_delta
data: {"type": "message_delta", "delta": {"stop_reason": "end_turn", "stop_sequence":null}, "usage": {"output_tokens": 15}}
```